`zoom-mcp` is the partner-built Zoom plugin's skill for AI-driven tool workflows over Zoom data. The plugin's routing skill, `zoom-general`, picks it when an AI agent chooses tools dynamically or when cross-platform AI tool interoperability is needed. Its stated reason is that MCP is optimized for dynamic tool discovery and agentic workflows. `zoom-general` also warns not to force raw REST-first routing when the task is AI-agent tool orchestration. The plugin is part of the `anthropics/knowledge-work-plugins` repository.